Claude's approval page, hosted on `auth.claude.com`, is where a customer decides whether to approve a developer's OAuth app in Claude Platform OAuth (beta). It presents three things about the app: its name, its logo, and what it asks for. The OAuth app is the product's registration with Anthropic, created in the Claude Console by an Admin of the developer's organization. For Linked billing, only someone with the Admin or Billing role in the customer's organization can approve on this page.